A migration checklist for a PHP service leaving Claude Opus 5 for Opus 5.5 or Opus 5.6 needs two thinking items. First, requests that never stated an effort drop from `high` to `medium`, so any call that should stay at `high` has to say so in `outputConfig:`. Second, calls that turned thinking off, which Opus 5 allowed below `xhigh`, now get a 400 whatever effort they carry. Searching the Anthropic PHP SDK calls for this argument finds the ones to change:

```php
thinking: ['type' => 'disabled'],
```